**Using `maxRetries` when building an `AnthropicClient`**

`maxRetries` takes the number of times the Anthropic Java SDK may retry a failed Claude API request. It is called on the builder returned by `AnthropicOkHttpClient.builder()`, so the number is part of the client's configuration. Leaving the call out keeps the default of two retries. This client is given four:

```java
import com.anthropic.client.AnthropicClient;
import com.anthropic.client.okhttp.AnthropicOkHttpClient;

AnthropicClient client = AnthropicOkHttpClient.builder()
    .fromEnv()
    .maxRetries(4)
    .build();
```